A business serving its customers through AWS or Google Cloud rather than through Claude Platform directly can still offer them Enterprise Frontier Safeguards (EFS). It should expect a different setup path, one in which its Anthropic account team provides several of the steps and confirms when the organization is ready to go on. The two platforms with this path are Claude Platform on AWS and Claude Models on Google Cloud (Anthropic managed).